"Who we are" is the opening section of the practice profile template in Anthropic's product-legal plugin (claude-for-legal repository). It records the product, whether the business is consumer or B2B, its regulators, international regions, and any consent decrees or active matters. It also captures company stage, investor-driven risk overlays (board reporting, directors-and-officers or D&O constraints, public-company disclosure gating) and jurisdiction footprint. Three further fields cover attitude to risk: risk appetite (conservative, middle or aggressive, plus category-specific deviations), "what keeps us up at night" in the user's own words, and the question the general counsel (GC) always asks.